**My project isn't software. It's a folder of plain-text manuals that need corrections. Is Claude's text editor tool meant only for programmers' files?**

No. The text editor tool in the Claude API works on text files in general, so source code and other text documents both qualify. With it, Claude can view a file, create a new one or edit an existing one.

The deciding question is how you want Claude to help. If a list of proposed corrections is enough, you may not need the tool. If you want Claude to work on the manuals hands-on, opening them and making the changes instead of just suggesting them, this tool fits the job. Your application still runs each command that Claude issues, because the tool is client-side and operates in your environment.